A developer who plans to integrate and deploy Claude on AWS, and who wants to build production-ready applications there, can learn the steps in 8 hours of Claude Academy material. The topics include implementing the API, giving Claude tools, building retrieval augmented generation (RAG) pipelines, and working with agents, all through Amazon Bedrock. The course that teaches this is titled "Claude with Amazon Bedrock".